**Q: Oops. I deleted my server from the MCP Registry and now I regret it. I figure it's gone for good and I have to start over under a new name?**

There is no need to start over. A deleted server in the MCP Registry can be restored by setting its status back to `active`.

Deletion in the MCP Registry is a status change: the `mcp-publisher status` command sets the server's status to `deleted`, which hides it from discovery and from default API listings. The metadata itself is never permanently removed, so the historical record of your server is preserved while it is hidden. The MCP Registry, the Model Context Protocol service at `https://registry.modelcontextprotocol.io`, is in preview, so breaking changes or data resets may occur before general availability.